**Q: Two Claude models both score above 90% on my coding eval. Is the expensive one still the safer buy?**

Not necessarily. When both models largely saturate a benchmark, meaning they solve nearly everything on it, the higher price may buy nothing measurable. Anthropic's SWE-bench Pro subset shows a case of this. Claude Fable 5.1 at its default `high` effort solved 92.3% of tasks in a single run and cost $1.19 USD per solved task. Claude Opus 5.5 at its default `medium` effort solved 92.8% at $0.22 USD per solved task.

The two scores match within run-to-run noise, and Opus 5.5 cost roughly one fifth as much. If your eval looks similar, compare the models on the hardest tenth of your tasks and on cost per completed task.